The droplinked plugin for Claude, which discovers and verifies products across droplinked's KYB-attested merchant network, provides seven tools:

- `find_inventory`
- `find_merchant`
- `get_feed`
- `find_affiliate_programs`
- `verify_brand_attestation`
- `get_brand_attestation_status`
- `get_trust_fabric_stats`

This list appears under "Tools" on droplinked's page in the Claude marketplace, where the plugin is also described as read-only agentic-commerce discovery.